`openTelemetry` is the client option through which the Anthropic TypeScript SDK configures OpenTelemetry tracing. It is passed to the `Anthropic` constructor. Given an object, it can name an explicit tracer provider in `tracerProvider` and set a content mode in `traces.contentMode`. The client below uses an existing OpenTelemetry tracer provider held in `provider` and the content mode `"content"`.

```typescript
import Anthropic from "@anthropic-ai/sdk";

const client = new Anthropic({
  openTelemetry: { tracerProvider: provider, traces: { contentMode: "content" } },
});
```